**Comparison: paying for extra Claude usage on Team and Enterprise plans**

Usage credits fund continued work after a member's seat reaches its included usage limit. How they are paid for and switched on depends on the Claude plan.

| Plan | Usage credits | When payment happens |
|---|---|---|
| Team | Available | In advance, as a pre-purchase |
| Seat-based Enterprise | Available | At the end of each month, for actual usage in the billing period |
| Current usage-based Enterprise | Do not apply | All usage is billed at API rates from the first token |

**Team.** Setup includes a purchase. An Owner or Primary Owner clicks "Enable" in Usage credits, found in Organization settings > Usage, and is asked to pay. Auto-reload comes next as an option: select "Reload when balance reaches" and enter the reload amount. The remaining steps are an organization-wide monthly spend limit and the choice between enabling credits for particular users or for the entire organization. Spend limits are how owners control the credits they bought.

**Seat-based Enterprise.** After an Owner or Primary Owner clicks "Enable" in Usage credits, the prompt asks for monthly spend limits, which can cover the whole organization, a seat tier or individual members.

**Usage-based Enterprise.** These plans include no usage allowance, so there is nothing to run out of and nothing for credits to extend.

Enterprise plans have one more control beyond the organization-wide limit, which is the ability to set spend limits at the group level.